**Catching bad field names, types and omissions before an Agent Skill fills a form**

A plan for filling a PDF can name a field the form lacks, supply a value of an incompatible type, or leave out a required field. All three problems can be caught before filling by comparing the plan, `field_values.json`, with the extracted field list, `form_fields.json`, which serves as the source of truth:

```bash
python scripts/validate_fields.py form_fields.json field_values.json
```

This check is the validation script step, and it is the most important part of the plan-validate-execute pattern in Agent Skills.